The fallback to `initialize`, the handshake that legacy Model Context Protocol (MCP) versions require, depends on the body of a `400` response in Streamable HTTP revision 2026-07-28. It concerns a client that supports both modern and legacy versions and tried a modern request first. If the body is empty or is not a recognized modern JSON-RPC error, the client falls back to `initialize` and keeps using the legacy version for subsequent requests. If the body does hold a recognized modern JSON-RPC error, there is no fallback: the client retries with the advertised `supported` versions or corrects the request.